A nonprofit director started a request for outside counsel last week and left it unfinished. Some questions about it remain unanswered, one paragraph needs rewording, and the whole thing still awaits her sign-off. She wants to know which part of her Claude setup is meant for this kind of work.

In the Lumnia plugin for Claude, that part is `lumnia-requests`. Its description says to use it when the user wants outside legal help or asks about their Lumnia requests, which it also calls RFPs. The tasks it names include drafting a request for law firms, answering Lumnia's questions, reviewing and editing the request, and approving it. The director's leftover work matches that list: the open questions from Lumnia, the edit to the paragraph, and the approval all fall within what `lumnia-requests` is intended for.